How many opt-in flags does one integration need? A contractor wiring up a freight-quote assistant over raw HTTP plans to define agents, start runs, read event streams, store credentials and coordinate several agents. He has drawn up a spreadsheet with an empty "flag" column beside each capability.

Nearly every row gets the same value. Claude Managed Agents is in beta, and the header `managed-agents-2026-04-01` enables Agents, Environments, Sessions, Events, Session Resources, Session Threads, Outcomes, Multiagent, Vaults, Credentials and Deployments. Calls such as `POST /v1/agents` (create the persisted agent config) and `POST /v1/sessions` (start a run that references it) both carry:

```
anthropic-beta: managed-agents-2026-04-01
```

Memory store endpoints are not covered. They take `agent-memory-2026-07-22` in its place, and a memory store request carrying both values returns a 400. His spreadsheet needs a second value for that row.